Twelve branches make up a regional library system, and its agent starts one helper per branch to write monthly circulation summaries. A contractor's checklist says that every self-hosted Claude Managed Agents server needs 4 vCPUs and 8 GiB of memory, and the library's developer wonders whether this job triggers that line.

The checklist dropped a condition. The helpers come from dynamic workflows, a beta feature in which an agent writes a script that starts many agents and combines their results. The 4 vCPU and 8 GiB recommendation applies when workflow runs often approach 128 agents at once, which is the most that one server runs with the default `scheduler.max_concurrent_turns`. Twelve agents are far below that point.

If runs later come near 128 regularly, apply those figures, plus 1 GiB with the Files API. Kubernetes uses `requests.cpu` and `limits.memory` under `server.resources` in the server values file; Docker Compose needs a sized host.